**I believed a stored vault credential in Claude Managed Agents couldn't be changed, so I've been deleting and recreating them. Is there an update call?**

There is. UpdateCredential is a `POST` to the credential's own path, and GetCredential is a `GET` on that same path:

```
GET  /v1/vaults/{vault_id}/credentials/{credential_id}    GetCredential
POST /v1/vaults/{vault_id}/credentials/{credential_id}    UpdateCredential
```

What GetCredential returns is the credential's metadata. A credential is one secret inside a vault, the container where Anthropic manages secrets on your behalf, so both calls need the vault ID and the credential ID. With the Python or TypeScript SDK, use `client.beta.vaults.credentials.retrieve` and `client.beta.vaults.credentials.update`. Requests made without an SDK need the beta header `anthropic-beta: managed-agents-2026-04-01`.